**A successful response can still carry outdated thinking**

A Claude API request can succeed even though its thinking blocks were written about a system prompt, tool list, or message that was later edited. In that case you pay for those blocks, and the model reasons from material that no longer matches the conversation. This can happen on Claude Haiku 5.5, Claude Sonnet 5.5, Claude Opus 5.5, and Claude Fable 5.1 if `prefix_mismatch_behavior` isn't set, and the same failure may instead return a 400 error. These four are the prefix check's "possible 400 error" models.